Nadia writes onboarding material for developers at a consultancy. She copied the list of what gets taken down from the public directory of Model Context Protocol (MCP) servers into a wiki page and labeled it as settled reference that needs no further updates.

That label overstates things. The maintainers of the official MCP Registry, which is still in preview, say they are still learning how best to run it and might change the moderation policy in the future. At present the policy removes illegal content, malware, spam and non-functioning servers, while leaving buggy, vulnerable, overlapping and adult-content servers in place. Nadia can keep that summary, but she should mark it as the current rules and link to https://modelcontextprotocol.io/registry/moderation-policy so readers can check the live policy before relying on her copy.